**Q: What does the grader's output look like in the Cookbook RAG guide's end-to-end eval? A numeric score?**

No, each verdict is true or false. In the Claude Cookbook guide "Retrieval augmented generation" (published July 2, 2024), a judge model compares each Generated Answer, the one produced by the retrieval augmented generation (RAG) pipeline, with a reference called the Correct Answer. It returns `<content>` holding an `<explanation>` and an `<is_correct>` value:

```xml
<content>
<explanation>The Generated Answer is correct. ...</explanation>
<is_correct>true</is_correct>
</content>
```

A failed answer gets `<is_correct>false</is_correct>`. The recorded run used Claude 3.5 Sonnet as the judge and Claude 3 Haiku for generation, so expect different absolute accuracy values if you re-run the evaluation on current models.